The full chatbot sample, as described in the Team Chat sample comparison of the partner-built Zoom plugin in Anthropic's knowledge-work-plugins repository, is best when a developer needs slash commands, cards and bot responses together. Its strength is that it shows the end-to-end chat lifecycle. The comparison warns that it has more moving parts than a simple receiver. It is one of four sample shapes weighed before building a Zoom Team Chat or chatbot integration.